Linked billing, the beta feature through which a Claude Console organization pays Anthropic for Claude usage in a third-party app, can't draw on some promotional credits. The purchased balance may therefore go down while a promotional balance stays the same. If nothing on the account can pay, the app's requests may be refused. After funds are added, the purchase can take some time to apply. Anthropic may update the list of what can pay as its credit programs change.